# Annotated Listing: Skills for an Agent on a Self-Hosted Sandbox

A finance team runs Claude Managed Agents (beta `managed-agents-2026-04-01`) on a self-hosted sandbox and wants its agent to handle Excel files and follow an in-house procedure. Skills, which are reusable resources of domain expertise, can reach an agent by two routes. Attached skills are declared on the agent definition. Repository skills come from a `github_repository` resource mounted on a session, and that resource exists for cloud sandboxes only. Repository loading is therefore unavailable to this team's sessions. The remaining route is the `skills` array, shown here with the Python SDK:

```python
agent = client.beta.agents.create(
    name="Financial Agent",
    model="claude-opus-5-6",
    system="You are a financial analysis agent.",
    skills=[
        {"type": "anthropic", "skill_id": "xlsx"},
        {"type": "custom", "skill_id": "skill_abc123", "version": "latest"},
    ]
)
```

**The call.** `client.beta.agents.create()` defines the agent, and `skills` sits beside `name`, `model` and `system`. In TypeScript, the same fields go into one object passed to `await client.beta.agents.create({...})`.

**First entry.** `type: "anthropic"` marks a pre-built skill, so `skill_id` holds a skill name. `"xlsx"` covers Excel, and `"docx"`, `"pptx"` and `"pdf"` are other examples of names.

**Second entry.** `type: "custom"` marks the organization's own skill, so `skill_id` holds the ID issued by the Skills API. `"skill_abc123"` is an example value to be replaced with the real ID.

**The third field.** `version` is optional in every entry. The first entry omits it and the second spells out `"latest"`.

If the team later moves this agent's sessions to a cloud sandbox, the definition can stay as written and a mounted repository can supply further skills. Attached and repository skills work together.